**Briefing: how bind mounts shape Anthropic Sandbox Runtime (srt) on Linux**

Anthropic Sandbox Runtime (srt) enforces filesystem rules in the operating system. macOS gets dynamically generated Seatbelt profiles, run through `sandbox-exec`, that list allowed read and write paths. Linux gets `bubblewrap` bind mounts that mark directories read-only or read-write from the configuration. Several Linux behaviours follow from the use of mounts.

**Denies with no place to mount.** A `denyWrite` path that is absent needs a mount point, and sometimes none can be created. If a file stands above the path, as with `denyWrite: ["f/x"]` where `f` is a file, srt binds that file read-only, which holds it there. If the directory refuses the user and the refusal is not theirs to lift (another user's directory, a read-only file system, an immutable directory), srt makes no mount point, because the sandboxed command is equally unable to create the path. Someone else lifting that refusal mid-run lets the running command create it. A directory the user owns that only its mode closes still gets a mount point, as `chmod` could open it.

**Profiles too long for the command line.** The wrapped string runs as a single `sh -c` argument, which Linux limits to 32 pages, or 128 KiB with 4 KiB pages. srt keeps 4 KiB spare for a caller's own prefix. Beyond that, the mount paths go into an unnamed `O_TMPFILE` file held open by the wrapping process, which bubblewrap reads through `--args` on fd 9. The file holds mount paths only; the environment and command remain on the command line.